**Apple Terminal: "Use Option as Meta Key"**

"Use Option as Meta Key" is the Apple Terminal checkbox that enables Claude Code's Option-key shortcuts, such as Option+P for switching models. It is under Settings → Profiles → Keyboard. Claude Code's `/terminal-setup` command and its first-run terminal setup prompt enable the setting only on macOS 26 and earlier. Both also turn off the profile's audible bell, except that `/terminal-setup` leaves the bell setting unchanged in screen reader mode.